**An unfamiliar limit mentioned on a call with a veterinary clinic**

During a check-in call, a clinic manager tells the maker of a pet-care reminder app that she saw a limit on spending while connecting to Claude. The developer searches his codebase afterward and finds no such setting, so he cannot say what she was looking at.

His reminder app uses Linked billing, a feature of Claude Platform OAuth. Customers of an app with Linked billing see spend caps, along with an approval page and emails. A spend cap fits what the manager described. Because customers see these caps, the developer should learn about them and add them to his support notes, so that the next clinic's question gets an informed answer.

The notes should carry a date. As a Beta Service, Claude Platform OAuth is prerelease software: its behavior can change during the beta, and it might not be suitable for production use.